Sales staff at a company that makes Java meeting-minutes software keep asking engineering which cloud routes to Claude the product could support. An engineer sits down to write a short answer based on the libraries available.

The Anthropic Java SDK has five cloud platform artifacts:

| Artifact | Platform |
|---|---|
| `anthropic-java-vertex` | Vertex |
| `anthropic-java-bedrock` | Bedrock |
| `anthropic-java-foundry` | Foundry |
| `anthropic-java-aws` | Claude Platform on AWS |
| `anthropic-java-google-cloud` (beta) | Claude Models on Google Cloud (Anthropic managed) |

Two pairs are easy to confuse. `anthropic-java-aws` is for Claude Platform on AWS and is a separate artifact from `anthropic-java-bedrock`. Likewise, `anthropic-java-google-cloud` is separate from `anthropic-java-vertex`, and it is in beta, which the engineer notes for sales.

Whichever artifact matches a customer's platform is added beside `anthropic-java`, at the same version, for example `3.24.0`.